**Q: If I have to stay in the Opus 4 family, which one is best? And do huge prompts cost extra?**

Claude Opus 4.8 is the most capable Opus 4 series model. It is highly autonomous, strong on long-horizon agentic work, knowledge work and memory, and its writing is clearer and warmer. The 1M context window comes at standard API pricing, with no long-context premium.

It has the same API surface as Claude Opus 4.7, so coming from 4.7 means swapping the model ID to `claude-opus-4-8` and re-tuning prompts, with no new breaking changes. The Models API in the Python SDK confirms the limits live:

```python
m = client.models.retrieve("claude-opus-4-8")
m.max_input_tokens   # context window (int)
m.max_tokens         # max output tokens (int)
```